At a small registered investment adviser (RIA), nobody keeps up the to-do list in the client database, but the founder writes long free-text comments after every call. He wonders whether a prep document can still tell him how a relationship is going. With the `/pre-meeting` skill in Anthropic's Claude for Financial Advisors plugin, it can.

Claude fills the Relationship Signals section first from the meeting-intelligence tool's AI results, summaries and, when the connector exposes them, insights. CRM freeform notes fields come next, such as meeting notes or comments on the contact or household record. CRM structured task or action-item fields are never used. The skill reasons that task fields track what's due, not what's true about the relationship, and are used inconsistently across RIAs. A CRM with an empty task list can still have a rich notes field.